A shell script at a shipyard exports the plugin list each night with cURL and stops as soon as a response has no rows. Some nights the export is missing older plugins.

The stopping rule is wrong for the List plugins endpoint (`GET /v1/organizations/plugins`) of the Plugins API, which serves Claude Enterprise organizations. A page can hold fewer than `limit` rows, or none at all, while the `next_page` cursor is still set. A short or empty page is therefore not always the last. The script must pass each `next_page` as `page` and stop only when `next_page` is `null`.

With cURL and the PHP SDK, the developer requests each page this way by hand. The list iterators in every other SDK keep requesting pages while `next_page` is set. The CLI does too, except with `--format raw`.